Validation of an Enterprise Managed Auth identity assertion, the signed JWT that Claude presents for a Team or Enterprise user, happens at the connector's authorization server. The server first checks that `iss` is an issuer registered for the workspace, meaning the customer's tenant in the developer's product. It fetches that issuer's keys and verifies the signature. Next it validates `typ`, `aud`, `client_id`, `exp` and `jti`, and then it returns an access token to Claude.